An airline's crew-scheduling backend is in Java, and Claude can swap flight attendants' shifts through a tool. A duty manager must be able to refuse a swap before it happens. The developer has heard that denying calls from the Claude API SDK tool runner (beta) is unreliable in some languages.

Denying a call from the loop is called a take-over: the code inspects the tool call in the yielded message, then sends the assistant message and a `tool_result` for every call itself. In Java the method is `runner.setNextParams(...)`, and it stops the tool function with no condition attached. Java is the only SDK where that holds. Ruby's take-over also stops the function, but `max_iterations` doesn't count those turns. TypeScript's and PHP's stop it only when a `tool_result` is pushed for every call. The Java code should still limit the number of turns.